**When a request needs multi-step reasoning or code generation**

Some requests in an Apple app call for multi-step reasoning, code generation or other more complex work. For these cases a developer can pass the request to Claude and stream the answer into the very view the app was already using. The handoff runs through Apple's Foundation Models framework, using the Swift package for that framework that Anthropic introduced on June 8, 2026.